**Resource cleanup in the email-agent demo**

Resource cleanup is one of the best practices in the Actions Specification (v2) for the email-agent demo, found in the anthropics/claude-agent-sdk-demos repository. It means pruning old action instances periodically. An action instance is what the chat agent creates during a conversation when it fills an action template with specific parameters, and it appears to the user as a one-click button. The advice concerns those instances, each identified by an `instanceId`.